The thinner the evidence about Claude API spend, the coarser the stated saving must be. With code alone, a cost lever's ceiling gets no specific figure, only an order-of-magnitude band or a relative bucket from "largest / medium / small". Add the application's `usage` logs or a user-reported bill total, and the ceiling becomes a percentage of the current bill. Only when usage and cost reports are in hand does it become a dollar range, and that range carries the label `measured`.